Desktop support engineer Casimir has pushed a policy that should turn off local add-ons in Claude Desktop across his university department's laptops, and he wants to see that it worked on a real machine.

The policy is the device key `isDesktopExtensionEnabled` set to `false`, a setting installed by a device management tool that stops desktop extensions (local MCP servers) from loading. To verify it on a managed computer:

1. Quit Claude Desktop and open it again.
2. In a browser on that computer, open the **Extensions** page in **Settings** at https://claude.ai/desktop/settings/desktop/extensions.

Claude Desktop then shows "Extensions are disabled on this device".

The check has one exception. If the organization uses **Block all desktop extensions**, the beta Enterprise control, that message appears whether or not the key is set, so it doesn't confirm the key. In that case Casimir generates a diagnostic report instead.